Silently linking the wrong records is the risk of sending HubSpot an association type ID that is stale or misremembered. Direction matters too, since the ID for `contact_to_company` differs from the one for `company_to_contact`, and an account may have custom labels of its own beyond the built-in types. For these reasons, the HubSpot plugin in Anthropic's `claude-tag-plugins` repository recommends that any doubtful ID be discovered live from the v4 labels endpoint, which returns type IDs and labels between two object types.

```
GET /crm/v4/associations/{from}/{to}/labels
```